**How to find out quickly that someone turned off your CMEK key**

With customer-managed encryption keys (CMEK), the key protecting a Claude workspace's data is controlled from your own key management service (KMS), so a change made there can stop Claude API traffic. These steps combine the available signals.

1. **Know which transition you are watching.** A key has four states: Not attached, In use, Unavailable and Deleted. Attaching leads one-way into In use. Disabling the key or removing Anthropic's access leads to Unavailable, where requests fail, and re-enabling or restoring access leads back. Deleting the key, from either In use or Unavailable, leaves data that Anthropic can't recover.

2. **Use organization webhooks.** On the Claude API, this beta feature can deliver an event after a key is disabled or Anthropic's access is removed. A second event arrives when the key works again, which suits closing the alert.

3. **Add a second signal.** Some cases produce no encryption key event, so a quiet webhook endpoint doesn't prove that the key is healthy. Alert on Messages API responses as well: while the key is disabled, requests in a workspace that uses it return a 400 error with the code `cmek_key_disabled`.

4. **Allow for the delay.** Disabling or revoking can need up to 1 hour to apply, and requests in flight in that period might succeed. A few successful calls just after a KMS change therefore don't show that the change was harmless. Within about an hour of the key being disabled, Anthropic can no longer decrypt the data under it.

5. **Route the alert to the KMS owners,** who can re-enable the key or restore access.